A video-captioning service runs on Claude Models on Google Cloud (Google managed). Its admin looks in the Verification Portal for the agreement that a platform accepts when it plans to offer zero data retention (ZDR) to its customers, and the agreement isn't there.

When the portal doesn't show the **Platform Zero Data Retention terms**, the step to take is to ask the Anthropic account team before going further. For Claude Models on Google Cloud (Google managed) there is a possible specific cause: a project might first need to be linked for **Customer use**. The admin shouldn't pick that project by guesswork. She asks the account team which project to link, and she also reads Anthropic's guidance titled "Keep ZDR off a Google Cloud project."